Timestamps, feature flags and client versions change during a long session, and a prompt that embeds them changes too. Claude API models with preserved thinking, for example Claude Mythos 5.2 or Claude Haiku 5.5, check replayed reasoning against the conversation that produced it, so a refreshed value in `system` or a rewritten opening message invalidates that reasoning. The same holds for the account line, environment, working directory, model version and developer-controlled instruction files. Announce each once in the first user turn (or an appended `role: "system"` message), then send deltas: new appended messages such as "Primary working directory: /repo/worktrees/x (was /repo)".